**Q: I'm new to workload identity federation on the Claude API, and I have a few IDs written down. What does the ID of a federation rule look like, so I pick the right one?**

Look for the prefix `fdrl_`. In the example response of the Update Federation Rule endpoint, the rule's `id` is `fdrl_01SDCCSbTxrXDpWc1phhtcfK`. A federation rule binds an external OIDC identity to Anthropic, and its ID is the value that fills the `federation_rule_id` path parameter in `POST /v1/organizations/federation_rules/{federation_rule_id}`.

The same example contains another ID with the same suffix, `svac_01SDCCSbTxrXDpWc1phhtcfK`. That one is the `service_account_id` inside the rule's `target`, so it identifies a service account and not the rule.